**I generated the certificates for our self-hosted Agent Proxy, but I'd like proof that Claude Code runners will accept the listener's certificate before I point them at it. What's the test?**

Copy `serving-ca.crt`, the certificate of the serving certificate authority you created for the proxy, to a machine in the runners' network. The listener certificate has to verify against that file with no other CA involved. Run this from that machine:

```bash
timeout 10 openssl s_client -connect <proxy-host>:8443 -CAfile serving-ca.crt -verify_hostname <proxy-host> -verify_return_error -brief </dev/null
```

Success prints `Verification: OK`. If runners reach the proxy by IP address, swap `-verify_hostname` for `-verify_ip`. This is one of the setup checks for the self-hosted Agent Proxy, which is in public beta.